# Worked Example: Staffing a New Claude Platform Workspace

A company that manages access through the Claude Console wants its search project kept apart from its other Claude API work, with billing and administration still handled centrally. Workspaces exist for this purpose: they separate projects, environments or teams, and each additional one can have its own members, service accounts, Developer API keys and resource limits. Priya, an organization admin, creates a workspace named Search.

**Who has access right away.** Priya holds Workspace Admin access in Search automatically, as organization admins do everywhere. Marco, an organization billing member, inherits Workspace Billing and can view the workspace's billing information. Nobody could have assigned him that role manually.

**Who must be added.** Organization users and developers need explicit membership:

- Lena, an organization developer who leads the project, becomes Workspace Admin so that she can manage settings and members.
- Tom will create keys and call the API, so he becomes a Workspace Developer.
- Ada only needs the playground and becomes a Workspace User.

These roles apply to Search alone. Tom may hold a different role in another workspace.

**Adding the service account.** Lena goes to `platform.claude.com/keys/service-accounts`, opens the account's menu and selects **Add to workspace**. She qualifies because she is both an organization developer and a Workspace Admin in Search. Priya could do it as an organization admin. Filtering the list by workspace confirms which accounts Search now has.

**Choosing key scope.** The search application gets a Developer API key scoped to Search, which confines it to that workspace's resources. A separate tool that works across several workspaces uses an organization-scoped key and selects the workspace through a workspace ID header on every Claude API request.